A neighborhood forum's moderation script works on abusive posts but crashes on friendly ones. The code looks up a reason on every result, yet the prompt told Claude to include `explanation` only when there is a violation.

Anthropic's Python `moderate_message` example for content moderation handles clean posts separately. With `assessment` as Claude's parsed JSON reply, the function ends like this:

```python
contains_violation = assessment["violation"]

violated_categories = assessment.get("categories", []) if contains_violation else []
explanation = assessment.get("explanation") if contains_violation else None

return contains_violation, violated_categories, explanation
```

The `violation` key is read directly. The other two fields are consulted only when a violation was found, and even then through `.get`, which tolerates a missing key. For an acceptable post, the categories default to `[]` and the explanation to `None`. Callers always receive three values in the same order, so the forum can check the first one and then either publish the post or show the categories and explanation.